**Q: I assumed the Scenario Analysis group in the initiating-coverage skill is where the bull/base/bear chart lives. Is it? And what goes under Competitive & Market?**

It is not. In the required chart list of the initiating-coverage skill, from Anthropic's financial-services repository, the Scenario Analysis group holds a single chart, chart_13 Operating Metrics Dashboard. The bull/base/bear chart is chart_14 Scenario Comparison (Bull/Base/Bear), and the skill files it under Financial Performance.

The Competitive & Market group has two charts: chart_17 Market Share Breakdown and chart_18 Competitive Benchmarking. A related chart, chart_16 Competitive Positioning Matrix, is listed elsewhere, in the Company 101 group. All of these are among the 25 charts that Task 4 (Chart Generation) requires Claude to create.